The basic Team Chat webhook handler in the Zoom plugin for Claude answers unsupported events and errors with different HTTP statuses. An event it does not handle is logged and still gets HTTP 200 with `{ success: true }`. An error whose message contains 'signature' produces HTTP 401, and any other error produces HTTP 500 with the error's message.

```javascript
} catch (error) {
  if (error.message.includes('signature')) {
    return res.status(401).json({ error: 'Invalid webhook signature' });
  }
  return res.status(500).json({ error: error.message });
}
```